When a request times out, a chess-coaching app retries the same conversation on an older model. The primary model is Claude Fable 5.2 and the backup is Claude Fable 5.1. The retries return normally, so the developer considers the fallback harmless.

There is a hidden cost. Some model switches drop a conversation's reasoning without raising an error, and going back from Claude Fable 5.2 to Claude Fable 5.1 is one of them: Claude Fable 5.1 can't read Claude Fable 5.2's thinking blocks. The backup model continues the lesson without the reasoning built up over the earlier moves.

Whether thinking is preserved depends on the particular pair of models. Before the app moves a conversation to or from Claude Fable 5.2 or Claude Mythos 5.2, the developer should check which switches keep the reasoning and choose the fallback with that in mind.